For a tutoring app, a solo developer sends Claude very different jobs: some ask it to fix the spelling in one sentence, and others ask it to work through a long geometry proof. He wonders whether the amount of reasoning that Claude does on each job is something he is supposed to think about at all.

The description of "The thinking lever", a session of Anthropic's Code w/ Claude 2026 event, says that it is. In its words, "Adaptive thinking and effort controls give developers a new decision: how much should Claude reason for a given task?" The question is posed per task, so the spelling fix and the proof can each be considered separately.

To help with that decision, the session covers thinking budgets and effort levels, along with the tradeoffs in cost, latency, and quality. Its page on claude.com offers a recording.